# Questions and answers: Entra token errors and the console in the Claude Office add-in

These answers follow the debug command of Anthropic's claude-for-msft-365-install plugin, which helps enterprise admins diagnose deployments of the Claude Office add-in.

**What does `AADSTS50194` indicate?** The message reads `AADSTS50194: …not configured as a multi-tenant application` or `Use a tenant-specific endpoint`. It appears when the app behind `graph_client_id`, or the `entra_scope` resource app, is single-tenant and the add-in build is old enough to still ask the `/common` authority for tokens.

**Can a manifest edit fix it?** Not on an old build, where no manifest workaround exists. The fix is to have users update to the latest add-in version. When `graph_client_id` is set, newer builds resolve a tenant-specific authority automatically.

**Why does `entra_scope requires graph_client_id` appear?** The `entra_scope` parameter was set on its own. Access tokens for a custom scope must come from the customer's own Entra app and not from the default app, so `graph_client_id` has to be set alongside it.

**Is that mistake caught anywhere else?** Yes. The build script also rejects `entra_scope` without `graph_client_id`.

**How does an admin see JS errors, the network tab or the add-in's debug logs?** By attaching the host operating system's browser devtools. The add-in runs in an embedded WebView that offers neither an address bar nor a built-in F12.

**Is the method the same everywhere?** No, each OS has its own recipe. On macOS the tool is Safari Web Inspector, and on Windows it is Edge DevTools.